**Three Blocked Projects Compared**

The Adversity Response Planning skill in Anthropic's Bio-Research plugin claims that adversity often leads to better projects than the original plan. It also credits adversity with forcing deep thought about alternatives, removing sunk-cost bias (since the path is blocked anyway), building critical problem-solving skills and making a researcher resourceful. Three cases in the skill show the claim at work: two are offered as historical examples, and one illustrates the difference between a fix and an upgrade.

| | PROTAC discovery (historical) | Steroid receptor study (historical) | Cell isolation (illustration) |
|---|---|---|---|
| Plan or starting point | Create molecules to degrade a specific kinase | Identify the one receptor for a steroid | Work on a particular cell type |
| Crisis | The molecules didn't work for the intended target | The steroid bound multiple receptors at different affinities | The cell type can't be isolated |
| Upgrade | Test systematically across the kinome | Ask how a finite receptor pool senses infinite lipids | Develop a new isolation method, then make it work for a whole class of cell types |
| Result | A map of the degradable kinome, and the finding that target engagement does not equal degradation | A combinatorial sensing model, likened to piano chords | A technology paper plus the original biology |

The cases differ in what changed. The PROTAC project widened its testing from one kinase to the kinome, the full set of kinases, and the skill judges the outcome more influential than if the original plan had succeeded. The steroid project changed its question, and the skill finds the answer more interesting than "receptor X binds steroid Y". The cell isolation case keeps its original biology and generalizes the method.